**`proxycommand` lines and Claude Desktop's jump host check**

A `proxycommand` line in `ssh -G` output, written as `ssh -W %h:%p <host>`, names a jump host that Claude Desktop 3.1623.0 or later checks against `sshHostAllowlist`, its list of allowed SSH hosts. The line still counts when it carries any of `-l`, `-p`, `-J`, `-q`, `-v`, `-N`, `-T`, `-x`, or `-a`. Hosts that follow `-J` are jump hosts as well. When the line runs some program other than `ssh`, the allowlist needs no entry for it.